**Q: So I've got a skill that works with a service over MCP, and the calls keep failing. I honestly can't tell whether my skill is at fault or the connection is. How do I separate the two?**

Take the skill out of the test. Anthropic's "The Complete Guide to Building Skills for Claude" recommends testing the MCP independently when a skill loads but its MCP calls fail: ask Claude to call the MCP, the connection that supplies the service's tools, directly and without the skill. The guide's sample request is "Use [Service] MCP to fetch my projects", with the name of your service in place of the bracket.

If that direct request fails, the guide's conclusion is that the issue is the MCP and not the skill.